**Q: How does my page inside Zoom talk to the Zoom client itself?**

Through the `@zoom/appssdk` SDK. In the Zoom Apps architecture reference that ships with the partner-built Zoom plugin (Anthropic's knowledge-work-plugins repository), this SDK is the bridge between a Zoom App's frontend, meaning the web app loaded in Zoom's embedded browser, and the Zoom client's APIs for meeting, user and UI. The frontend imports the SDK and calls methods on it:

```javascript
import zoomSdk from '@zoom/appssdk'
zoomSdk.config({...})
zoomSdk.getMeetingContext()
```

The `{...}` is a placeholder for your configuration object. Calls such as `zoomSdk.config` and `zoomSdk.getMeetingContext` cross the SDK bridge to reach the Zoom client.